**Step by step: how an agent investigates a trading execution problem**

Among the front-office use cases in Anthropic's guide "The AI Investment Firm" is the investigation of execution problems on a trading desk. The work follows a sequence that begins with an anomaly and reaches a human reviewer.

1. **Something looks wrong.** The triggers that the guide names are fills, latencies, or profit and loss (P&L) that do not look right.
2. **An agent gathers evidence.** It draws on three kinds of material: logs, tick data and configuration. Its access to all three is read-only.
3. **The agent ranks likely causes.** Having collected the evidence, it puts the probable explanations in order.
4. **A fix is proposed.** After the ranking, the agent submits its suggested fix in the form of a pull request.
5. **An engineer reviews it.** The pull request is there for an engineer to review.

The guide states an outcome for this workflow. When fills or latencies look wrong, agents collect evidence from logs, tick data and configuration and rank the likely causes, so engineers can diagnose incidents faster. This is one half of the outcome that the guide gives for trading and execution as a whole. The other half concerns traders, who according to the guide get same-day answers to cross-asset questions.